**Q: My `ClaudeSDKClient` block has already exited. I have `session_id` and `checkpoint_id` saved. How do I roll the files back now in Python?**

A: Open a new client that resumes the session, with file checkpointing enabled again. In the Python Claude Agent SDK, an empty prompt opens the connection, and you call `rewind_files()` from inside the response loop, then break out:

```python
async with ClaudeSDKClient(
    ClaudeAgentOptions(enable_file_checkpointing=True, resume=session_id)
) as client:
    await client.query("")  # Empty prompt opens the connection
    async for message in client.receive_response():
        await client.rewind_files(checkpoint_id)
        break
```

Here `checkpoint_id` is the user message UUID captured during the original run, and `session_id` came from its `ResultMessage`. The original session must also have had `enable_file_checkpointing=True`. The call restores files on disk only; the conversation history and context stay intact.